**Can I judge a bucket by its writes, or by its check result?**

Neither is enough by itself for customer-owned storage on the Claude API. Successful writes say nothing about a setting that someone changed, and a newly added lifecycle rule is one such change that makes the bucket fail. A passing result has its own blind spot: if the only broken pieces are the IAM roles for Transcripts and Safety Cases, both storage events from organization webhooks (beta) might be missed. Look in the bucket for those objects yourself, because Anthropic's daily check can pass in that state and `status.healthy` might stay as it was.